Typing the word `ultracode` in a Claude Code prompt can start a workflow. To use the word without that effect, set `workflowKeywordTriggerEnabled` to `false`. Having Claude plan a workflow unprompted for every substantive task is controlled by a settings key that is itself named `ultracode`. The number of agents that Claude aims for in dynamic workflows comes from `workflowSizeGuideline`. Each of the three is valid in `~/.claude/settings.json`, `.claude/settings.json`, `.claude/settings.local.json` and the managed settings an organization deploys.